A warehouse inventory assistant receives a finished stock count at the same moment a manager types a follow-up question. The developer puts the question first and the count after it, and the Claude Messages API answers with an `unexpected tool_use_id` error.

The assistant uses async tools on a message thread, where a create request starts the thread and continue requests follow. A running result (for a call still in progress) or a late result (one delivered afterward) is sent on a continue request like any other new message. Late results have a position rule: they belong in the first message of the request, ahead of any text in that message. Anywhere else in `messages`, a late result can trigger a 404 error or the `unexpected tool_use_id` error.

The developer reorders the first message so the stock count's late result leads and the manager's question follows.